**Avoiding a swap of real history for an empty block**

Clearing a conversation makes sense only if a summary stands in for it. Under threshold compaction on the Claude Messages API (beta) with `pause_after_compaction` set, a `compaction` block can come back with no summary inside. The follow-up request is sent either way, but in that case it carries the untouched full history. The Python value that separates the two paths is the block's `content`, checked against `None`.

```python
if compaction_block is not None:
    # Continue the request, with the full history if there is no summary
    response = client.beta.messages.create(
        betas=["compact-2026-01-12"],
        model="claude-opus-5-6",
        max_tokens=16000,
        messages=messages,
        context_management={"edits": [{"type": "compact_20260112"}]},
    )
```